`tag_key_archived` is a project tag error in the Claude API's beta, sent with HTTP status 400. It reports that the tag key is archived. Two restrictions follow from that state. Values cannot be added to the key, and a project's value for the key can only be removed or sent back unchanged.

```
error_code: "tag_key_archived"
details: BetaTagKeyArchivedErrorDetails
```